**Q: I need to convince my team to change how our MCP server reports invalid tool input. What are the arguments for it?**

SEP-1303, a Final proposal for the Model Context Protocol (MCP) created 2025-08-05, gives four benefits of reporting validation failures as Tool Execution Errors, which are tool results with `isError: true` that get forwarded to the model:

1. Task completion rates rise, because models correct validation errors without human intervention.
2. Users have a better experience, with fewer failures and tasks that finish faster.
3. The approach draws on a strength of modern LLMs, which excel at understanding and responding to error messages.
4. API calls drop, since a model that corrects itself on the first error needs fewer retries.

For binding requirements, point your team to the current MCP specification and its changelog, because the SEP is a historical record.